Admin consoles stay untouched at the very start of an enterprise Claude Cowork rollout. First come tasks such as naming the rollout team, deciding how the Claude Desktop app gets installed, picking an org architecture, and checking endpoints and the network. This opening work is known as planning and prerequisites. One item, the security review, can proceed alongside the rest at the same time.